After a mixed month, a growth marketer at a fitness app wants more than a list of good and bad numbers. He wants to know what to repeat and what to repair.

Two sections of the report built by the `performance-report` skill in Anthropic's Marketing plugin (knowledge-work-plugins repository) deal with this. What Worked gives the top 3-5 wins with specific data, a hypothesis for why they performed well, and how to replicate or scale them. What Needs Improvement gives the bottom 3-5 performers with specific data, hypotheses for the underperformance, and recommended fixes. In both sections the explanations are labeled as hypotheses, so the marketer should read them as proposed causes. Each section ends in action: scaling for the wins and fixes for the weak performers.